**Q: Which file formats can I get out of a Claude artifact? Some of my work has to end up in other apps.**

An artifact is a standalone output you create with Claude, and its export formats match the kind of thing you made:

- **Deck (Claude Slides):** .pptx or .pdf
- **Design (Claude Design):** .pptx, .pdf or .html
- **Doc (Claude Docs):** Google Docs or .docx

Decks, designs and docs are paid-plan features. A landing page design can leave Claude as .html, for example, while a project brief written as a doc can move to Google Docs. Apart from these exports, you can copy or download any artifact directly from the artifact window, the dedicated window beside your conversation.